A wedding-seating planner built on the Claude API has grown to dozens of modules, and its lone developer plans to skim each file by eye before moving the `anthropic` Python SDK from 0.x to 1.x. Searching is the method that fits this job. The 1.x upgrade has a known set of signal strings, names whose presence in code points to something the release may affect. The literal ones are found with ripgrep in fixed-string mode, with line numbers:

```bash
rg -n -F "with_raw_response" src/
rg -n -F "completions.create" src/
rg -n -F "compaction_control" src/
```

Virtualenvs, `.git`, build output and vendored code are left out of the search, and installed packages and vendored third-party code are never edited. Each remaining hit is classified before any edit, because some are unrelated uses of the same name.